# Design Note: Two Connection Paths for Claude for PowerPoint

Claude for PowerPoint, part of the Claude for M365 add-ins, can reach Claude through a Claude account or through a third-party platform. The path determines whether users need accounts and where the model list comes from.

## Path 1: Claude account, direct to Anthropic

Users on Pro, Max, Team, or Enterprise plans sign in with their Claude account. Their use of the add-in is associated with that existing account and is subject to the same usage limits.

On this path the add-in sends conversations to Anthropic, including the content that Claude reads from the presentation and any attached files. Clearing chat history in the add-in removes only the browser's copy and leaves in place the messages and files that Anthropic keeps.

Two filters shape the model list. Claude for M365 offers a curated subset of Claude models, the ones that work best for Office tasks, so the list can be shorter than in Claude.ai. The organization's model access settings also apply, and a model appears only if the user's role permits it.

## Path 2: Third-party platform

An organization that routes AI traffic through Amazon Bedrock, Google Cloud Vertex AI, Microsoft Foundry, or an LLM gateway can have its admin deploy the add-in without individual Claude accounts.

Here the Claude.ai model access settings do not decide what users see. The available models come from the chosen platform and from the admin's configuration.

## Consequence for admins

Model availability is managed in different places: role-based model access settings on the first path, and the platform plus the admin's configuration on the second.